Tomás, who administers Claude Code at a logistics company, wants only company-deployed and built-in mods to run. A mod is a plugin whose behaviour lives in a hooks module. He sets an option of the built-in sec-default mod in managed settings:

```json
{
  "pluginConfigs": {
    "cc-plugin-sec-default@builtin": {
      "options": { "allowManagedModsOnly": true }
    }
  }
}
```

While `allowManagedModsOnly` is set, sec-default keeps out any `user`-tier hooks module at the `plugin.register` event: one a person installed, named with `--plugin-dir`, or keeps in their mods folder. The plugin continues past the user tier with `provides.modules` emptied, or, if it is in a dev-mods folder, it is refused whole.

A second option, `forceHotReloadPrompt`, concerns dev-mods folders. While managed settings set it, a plugin in a session's dev-mods folder is asked about, with or without a hooks module, unless a person already said yes to that folder there.